A continuous improvement lead opens a data report, adds up the category counts by hand, and gets a number different from the headline. From then on he doubts everything else on the page. The `data-consolidate` skill in the Claude for Manufacturing plugin is written to prevent that. It tells Claude to reconcile the figures block, which holds every count the data quality report states, before writing a word from it.

Two checks must hold. Exact matches plus matches after normalization must equal the matched total. The normalized total must equal the sum of the mismatch classes that make it up.

The skill gives its reason directly: a headline that disagrees with the report's own class counts is the first thing a reader finds, and it discredits every finding beside it.